**Where does `eager_input_streaming` go, and on which tools?**

*My Claude Haiku 5.5 request has `computer_toolset_20260801` plus three tools I defined myself. Only one of them, a file writer, ever benefited from fine-grained streaming.*

Set it on that one tool. In a Claude Haiku 5.5 request with a toolset entry, fine-grained tool streaming is switched on per tool: each user-defined tool that needs it gets this field in its definition.

```json
"eager_input_streaming": true
```

Your other two tools can go without it. The field replaces the `fine-grained-tool-streaming-2025-05-14` beta header, and you must remove that header as part of the change. A request that sends the header alongside a toolset entry such as `computer_toolset_20260801` returns a 400 error.